**Q: Got a 400 after setting effort on a single message in my Claude API conversation. I thought that was the cache-friendly way to do it?**

It is cache-friendly, with a condition. A per-message effort change preserves the prompt cache only when two things accept it: the model you're calling and the `thinking` setting your request sends. In any other combination the API returns a 400 error, so one of those two is the probable cause here.

Look at the exact model and `thinking` value your code sends, and confirm that the pair supports per-message effort. If it doesn't, top-level `effort` can still be changed, but treat that as starting the cache over, and schedule it between conversations or on the first request after a compaction.